**Moving a conversation to another model or account**

When a conversation with preserved thinking moves to a Claude model that can't read the earlier model's thinking blocks, the Claude API drops them, and you should go on sending the entire conversation. Blocks produced by a different account are dropped as well. You have nothing to repair in either case. With the `thinking-binding-controls-2026-08-01` beta header, each drop shows up in `input_transformations` as `thinking_dropped`, with reason `model_binding_mismatch` for the model case and `organization_binding_mismatch` for the account case.